**One of our engineers left last month. Can I still look up the plugins she built? And if I mistype her ID, will I get a 404?**

You can still find them. In the Plugins API for Claude Enterprise organizations, pass `owner_user_id` (an ID starting with `user_`) to `GET /v1/organizations/plugins`. It matches a member's plugins even after that person has left.

A typo may go unnoticed, though. When `owner_user_id` or `marketplace_id` matches nothing in your organization, the endpoint returns an empty page rather than an error.

The other filters are `owner_type` (`organization` or `user`), `marketplace_id`, and four date bounds that take RFC 3339 timestamps: `created_at[gte]`, `created_at[gt]`, `created_at[lte]` and `created_at[lt]`. Filters are combined with AND, so a plugin must satisfy every filter you send.